The `auth.issuers` key lists every OpenID Connect issuer whose tokens a self-hosted Claude Managed Agents server accepts, which makes it the core of single sign-on configuration. No default value exists. The key is file only, so it has no matching environment variable and must be written in the server's YAML settings file. With Docker Compose that file is `compose.config.yaml`, and on Kubernetes it is the `server.config` value of the server Helm chart. Restart the servers after editing it.